# Enterprise Frontier Safeguards and protected health information

Enterprise Frontier Safeguards (EFS) is Anthropic's beta Zero Data Retention (ZDR) offering for eligible organizations that use Claude's most capable models. Its restrictions on protected health information (PHI) operate at the workspace, the organization and the platform.

**The workspace.** Do not send PHI to any workspace that uses EFS. EFS is not HIPAA-eligible, and it sits outside your Business Associate Agreement (BAA).

**The organization.** On Claude Platform, accepting the terms unlocks EFS only if the organization doesn't process PHI. Signing a BAA with Anthropic provides no exception.

**The platform.** For customers with a BAA, EFS currently isn't available on Claude Models on Google Cloud (Google managed), nor on Amazon Bedrock.

**A BAA together with Legacy ZDR.** A company that has both arrangements uses EFS in a new organization. It must avoid confirming that its existing organization is PHI-free. That applies to both places where the confirmation could be given, the Verification Portal and the account team.

## Where accepting the terms happens

Acceptance is the middle step of getting EFS for an organization's own use, so PHI status is worth settling before it. First, the organization applies if the Programs page in the Claude Console (`platform.claude.com/settings/programs`) doesn't list **Enterprise Frontier Safeguards**. After Anthropic confirms eligibility, an Organization Admin accepts the terms on that page. Setup comes last and follows the EFS setup guide for the organization's platform.